A business journalist is writing about whether people inside companies still believe AI agents will pay off, or whether enthusiasm has faded. He needs a figure he can attribute.

The survey conducted with Material for the 2026 State of AI Agents Report supplies one: 96% of respondents felt optimistic about the business impact of AI agents at their company. The figure concerns respondents' own companies and records sentiment. The report presents it as similar in spirit to a finding from Anthropic's 2025 Economic Index, in which businesses deployed AI where model capabilities were strong and automation created real economic value, and the most expensive tasks saw the highest usage. In his article, the accurate attribution is to the report's survey with Material.